Offer, angle and format are the three things a set of ad drafts can test separately: what the ad promises, why the reader should care (usually by pointing to a different pain), and how it is shaped (question or statement, short or specific). Anthropic's Small Business plugin assigns these to Variants A, B and C respectively. Its ad-manager skill asks Claude for three variants per ad slot, with Claude saying which one thing each variant is testing.